The Claude Console enforces two rules when you publish a Sign in with Claude OAuth app (beta). It doesn't let you publish while any of the app's tabs holds unsaved changes, so save them first. It also can't send a review from any workspace except your organization's default workspace. A third check applies to a confidential client, the type for apps with a back end: set up client authentication, with a client secret or a signed JWT, before you publish.